# Troubleshooting session startup in the TypeScript Claude Agent SDK

**The first turn is slow while MCP servers connect.** Version 0.3.274 added `CLAUDE_CODE_MCP_STARTUP_WAIT_MS`, passed via `env`. It bounds the first-turn wait for connecting MCP (Model Context Protocol) servers, and `0` disables the wait:

```ts
env: { CLAUDE_CODE_MCP_STARTUP_WAIT_MS: "0" }
```

That release also removed the wait of up to 2 seconds for servers from settings files or plugins whose tools tool search defers. Servers in `options.mcpServers` were still awaited. Version 0.3.284 added an exception: servers named in `allowedTools` or by an `mcp_tool` hook still get up to 2 seconds, even with the variable at `0`.

**It is unclear which phase takes the time.** On a stream-json host, set `CLAUDE_CODE_EMIT_STARTUP_TIMING=1` (added in 0.3.274). The session's first `system/init` message then carries `startup_timing`, the per-phase breakdown that cloud sessions already emitted.

**The run exits during startup.** Read `startup_failure_reason`. Version 0.3.274 added it to the error result that a stream-json run writes before exiting, and it covers known startup failures.

**A server's origin is unknown.** MCP server status rows gained `source` in 0.3.274, alongside `mcp_server` in tool hook inputs and `mcpServer: {name, source}` in `canUseTool` options. Hosts can base trust on `source === "sdk"`.

**The transcript shows a notice about a hook timeout.** Version 0.3.273 added a one-line notice for when the SDK host's `SessionStart` or `Stop` hook callback times out. It is shown once until the host answers again, so a single notice does not prove that there was only one timeout.